**Task budget in brief**

A task budget is a Claude Platform limit counted in tokens. All of the requests in one agent loop draw on the same allowance, and the model watches the remaining amount fall as it works. Because the model sees the count and nothing enforces it, a task budget is a signal, unlike a stop such as `max_tokens`. It is suited to loops that run unattended. Its hold on wall-clock time is loose: a task budget limits seconds only indirectly.